# Decision Guide: Choices an Author Makes When Generating a plugin-dev Agent

Claude drafts the configuration in the plugin-dev AI-Assisted Agent Generation Template, but several decisions belong to the plugin author. The template's sample agent, `code-quality-reviewer`, shows one way each can be settled.

**What is the agent for?** Step 1 of the template has the author consider the task the agent should handle and its key responsibilities. The sample agent's task is reviewing code changes.

**When does it trigger, and is it proactive or reactive?** These are the other two Step 1 questions. The sample agent covers both modes. It is invoked proactively after the assistant writes or modifies code, before the task is declared done, and it is also invoked when a user explicitly requests a review of recent changes. The triggers appear in the generated `whenToUse` field, which is flat prose on the pattern "Use this agent when... Typical triggers include [scenario 1], [scenario 2], and [scenario 3]." It closes by directing the reader to "When to invoke" in the agent body for worked scenarios.

**Which model setting?** The template's frontmatter sets `model: inherit`, and the sample agent keeps that value.

**Which color?** Six are offered: blue, cyan, green, yellow, magenta and red. The sample agent uses `color: blue`.

**Should tools be restricted?** The `tools` array is optional and limits which tools the agent has. The template illustrates it with `["Read", "Write", "Grep"]`. The sample reviewer, saved as `agents/code-quality-reviewer.md`, uses a different set:

```markdown
tools: ["Read", "Grep", "Glob"]
```